Lena maintains a change log for her team's infrastructure and wants each retired MCP tunnel recorded with its name, its address and the time it was shut down. So far she has typed these details in by hand.

The response of the Claude API's Archive Tunnel endpoint can fill the log. `POST /v1/tunnels/{tunnel_id}/archive` returns a `BetaTunnel` object, which represents the MCP tunnel. An example 200 response looks like this:

```json
{
  "id": "id",
  "archived_at": "2019-12-27T18:11:19.117Z",
  "created_at": "2019-12-27T18:11:19.117Z",
  "display_name": "display_name",
  "domain": "domain",
  "type": "tunnel"
}
```

Her script copies `id`, `display_name`, `domain` and the timestamps `archived_at` and `created_at`; `type` has the value `"tunnel"`. Archival is irreversible. The Tunnels API is a research preview, requires `anthropic-beta: mcp-tunnels-2026-06-22`, and may change without a deprecation period.